**Q: I've been running everything through one long Claude Code session and it's getting unwieldy. In what situations does Anthropic say to split work out to subagents?**

Anthropic's March 2026 guide "Skills explained" names four uses for subagents, the specialized assistants in Claude Code and the Claude Agent SDK that have their own context windows and tool permissions:

- **Task specialization:** code review, test generation and security audits.
- **Context management:** keeping the main conversation focused while specialized work is offloaded.
- **Parallel processing:** multiple subagents working on different aspects simultaneously.
- **Tool restriction:** limiting specific subagents to safe operations, such as read-only access.

Context management is the one that speaks most directly to an unwieldy session.